`claude plugin`, `mcp`, `update`, `doctor` and `auth logout` are Claude Code commands whose output became consistent in version 2.1.326. On a terminal, all five now mark success, failure and warnings the same way. The change is limited to terminal display: when the output of these commands is piped, it keeps its old form.